# How to start the reference custom tool loop in Python (Claude Managed Agents)

The reference custom tool loop is the reconnecting, restartable client loop for answering custom tool calls in a Claude Managed Agents session. These steps prepare and launch it.

**1. Check versions.** Use Python 3.11 or later and `anthropic` 2.19.0 or later. Permission policies on custom tools first shipped in 2.19.0 of the Python SDK.

**2. Create an async client.** The loop works with the beta sessions namespace:

```python
from anthropic import AsyncAnthropic

sessions = AsyncAnthropic(max_retries=10).beta.sessions
```

**3. Write two `async` functions.** You supply `call_tool(name, input)`, which executes a tool, and `approved_by_user(name, input)`, which asks your user whether a call may go ahead. The loop awaits both:

```python
approved = await approved_by_user(call.name, call.input)
text = await call_tool(call.name, call.input)
```

**4. Make every tool safe to repeat.** If the process dies while a tool is executing, the restarted loop executes that tool again. Write each tool so that a second run of the same call does no harm.

**5. Send the `user.message`, then start the loop.** On startup the loop reads the session's history. If the most recent turn in that history has already finished, the loop ends immediately. Starting it ahead of the message can therefore make it exit with nothing done. This order is the reverse of the simple streaming loop, a single pass over `client.beta.sessions.events.stream(session.id)`, where you open the stream first and send the message afterwards.